**Can a slow gateway make the model menu in Claude for Outlook disappear? Ours does return the list eventually.**

A late answer doesn't count. On an LLM gateway that uses `gateway_api_format: anthropic`, the model menu at the bottom of the Outlook chat pane depends on a successful response to `GET /v1/models` within 5 seconds. Test the request with a user's token, since that is the call the menu relies on, and confirm both that it succeeds and that it finishes inside the limit. Do this check before asking Outlook users to reopen the Claude pane. The response also has to list a supported model under an ID that Outlook accepts, such as `claude-opus-4-7`.